`anthropic-workspace-id` is a request header whose value is a workspace ID. Requests from the Anthropic Python SDK need it when the API key is a personal or service account key scoped to the organization. The SDK provides a per-request option for selecting the workspace. API keys are one of several authentication options, which also include Workload Identity Federation.